**Q: I want Claude Code to refuse reads outside my working directories, except for one folder. I assume both the block and the exception go in `.claude/settings.json`?**

Only the block can go there. `permissions.blockReadsOutsideWorkingDirectories` makes the file tools refuse reads outside the working directories in every permission mode, and it is allowed in any settings file: user, project, local, or managed.

The exception is a separate key, `permissions.blockReadsExemptPaths`, which exempts folders or files from that block. It is a host-only key, meaning that it takes effect only through the `--settings` flag, the Agent SDK's `settings` option, or the SDK's `applyFlagSettings()` method. To exempt your folder, pass the key by one of those three routes instead of writing it in the project file.